Researching businesses and individuals through Google takes compliance analysts hours, cannot be audited, and is hard to standardize. As told in an Anthropic customer case study, this open-source research goes on at every financial institution. The company that recognized the problem while looking past its existing enterprise clients was Parcha, which helps banks and fintechs with customer onboarding and compliance.